An automated test for a comic-book translation tool removes all credentials and expects the Claude API to answer 401. The tool uses the TypeScript SDK, and the test fails because no 401 ever arrives.

With no credential configured at all, the Python and TypeScript SDKs fail before sending the request. Nothing reaches the server, so there is no 401 to catch, and the test must expect a local failure.

The Claude API does return 401 `authentication_error` when a request arrives with an authentication problem. The causes include a missing `x-api-key` or `Authorization` header, an API key in an invalid format, and a key that has been revoked or deleted. To exercise the real 401 path, the test can supply a revoked key so that the request is actually sent. The tool then needs two handlers: one for the SDK's early failure and one for the non-retryable 401.